**Commit message: stop treating session overrides as additive**

```
fix(sessions): send complete values in agent_with_overrides
```

Our trial launcher creates Claude Managed Agents (beta) sessions with `agent` set to an object of `type: "agent_with_overrides"`. That form lets a single session depart from the agent's saved configuration with no new agent version, and we use it for the two typical cases: trying another model and granting one extra tool. The launcher assumed that the platform merges what we send into what the agent has. It does not, since each supplied field replaces the agent's value in full.

**Extra-tool trials.** We sent `tools` containing only the new tool, which left those sessions without any of the agent's other tools. The launcher now sends the full list of tools that the session should have, new one included.

**Model trials, effort.** We sent `model` with only an `id`. The `effort` saved on the agent's `model` object was not carried over, so trials ran at the new model's default effort level. The launcher now places `effort` inside the override's `model` object. Callers must pick a level that the target model supports, or session creation returns a 400 error.

**Model trials, geography.** The same replacement removed the agent's `inference_geo` pin, the setting that fixes which geography serves model requests. Those sessions followed the workspace's `default_inference_geo` instead. The launcher now includes `inference_geo` in the override's `model` object whenever the trial should stay pinned. The platform checks that value against the workspace's `allowed_inference_geos` when the session is created.

Fields that a trial does not change are now omitted, so they are inherited from the referenced agent version.